**Q: As the engineer deploying our Claude Enterprise MCP tunnel with Docker Compose, what should I ask the Owner to send me, and how?**

Ask for up to four values once the Owner has created the tunnel in claude.ai: the tunnel ID (it starts with `tnl_`), the domain (like `abc123.tunnel.anthropic.com`), the connect token, and the setup token. The setup token doesn't exist if you use your own certificates.

The Owner can simply give you the ID and the domain. The tokens travel through your organization's secrets manager. They're powerful: any tunnel client that connects with the connect token can receive any request for the tunnel, and a setup token's holder can add or revoke a certificate authority on it.